In a corporate training tool, an author chats with a reviewer built on the Claude API, then drops in a whole slide deck: eighteen images, each followed by a text block of speaker notes. That request reuses none of the earlier conversation, and no error appears.

The cause is the lookback window of prompt caching. A breakpoint, meaning a block marked with `cache_control`, walks backward at most 20 positions to find a prior cache entry. The deck added thirty-six blocks, so the marker at the end of the turn cannot reach the previous entry and misses silently. There are two fixes. Add an intermediate breakpoint every ~15 positions in long turns, or put the marker on a block within 20 positions of the previous turn's last cached block.

```json
{"type": "text", "text": "<notes for slide 7>", "cache_control": {"type": "ephemeral"}}
```